A systems administrator for a chain of retail stores has a cleanup script that needs to run on many machines. Afterwards he wants to know how the run went, and he is tired of opening yet another window just to look.

LogMeIn Resolve, the endpoint management platform his company uses, has a connector for Claude that lists this under automating the busywork. According to the marketplace listing, the connector can run scripts and Remote Execution jobs across the device fleet and then check their status without the technician opening a separate console. The administrator can ask for the run in Claude and ask about its status in the same conversation. The connector acts on behalf of the signed-in technician, so it stays within the Resolve permissions his account already has.